An office manager has collected proposals from several suppliers, each saved as a PDF on his computer. His director wants a side-by-side comparison, and he is unsure how to phrase such a job for an AI tool.

Anthropic's Claude Cowork product guide offers a model. Its Claude product matrix, a table of which Claude surface suits which work, gives this example task for Claude Cowork: "Read the five vendor PDFs in my Downloads folder, compare them on price and SLAs, and put the result in a spreadsheet."

The request names the input and its location, the two points of comparison, and the output format. It suits Claude Cowork because the product reads files on the machine directly and produces Excel files. The office manager can adapt the wording to his own suppliers and enter it in the Claude desktop app, where Claude Cowork runs.